**How an MCP connector gets checked for the Claude directory**

Every MCP connector sent to the Claude directory goes through Anthropic's automatic scan, while a human review is added for only some of them. A request for changes or a declined listing can come from either check. Approval doesn't list the connector by itself, since publishing is left to the developer. Unless a check asks for changes or declines it, the default outcome is approval as a Community connector.